Firmware engineers at a drone manufacturer let an agent work for hours on their toughest timing bugs. It runs on Claude Fable 5.2 at `high` effort, solves most cases and misses a few. A manager asks whether turning the model up one notch would close the gap.

The next notch is `xhigh`. Effort sets how much Claude Fable 5.2 thinks and how many tokens it uses, and `xhigh` is meant for the hardest long-running coding and agentic work, specifically where a gain has been measured. Expectations should be modest: on Anthropic's internal coding evaluations, `xhigh` raised scores slightly and used many more tokens.

So the team measures first. It replays a set of past bugs at `high` and at `xhigh`, compares fixes against token use, and adopts `xhigh` only for the kinds of bugs where the improvement shows up.